A small game studio checks every release by hand: someone visits the web store page, and someone else opens the desktop launcher. The studio's Python developer would like Claude to take on both chores and wonders whether they have to be rebuilt as a long list of custom functions.

Claude Platform has two tools that match these chores, the browser use tool and the computer use tool. The Anthropic Python SDK can run both of them, and the way to do it is with the SDK toolsets. The `@beta_tool` decorator serves a different need: it turns one of your own Python functions into a tool by generating a schema from its signature and docstring. For browser use or computer use, the SDK toolsets are the route to take. The SDK requires Python 3.10 or later and installs with:

```bash
pip install anthropic
```